Between 1 and 128 characters, drawn only from letters, digits, underscores, and hyphens, with no duplicate in the same agent: these are the limits Claude Managed Agents (beta) places on what a custom tool is called. A custom tool is one executed by the developer's code, declared with `"type": "custom"`. Dots and spaces fall outside the allowed set. The field these limits govern is the tool's `name`.